**When a CI incident opens at Anthropic, does Claude Tag look at several systems at once rather than one after another? That's my understanding.**

Your understanding is right. Per Sachin Malhotra's August 18, 2026 article, Claude Tag kicks off a dynamic workflow in which an orchestration agent spins up executor subagents to investigate each dependency and source of truth. For Anthropic's Continuous Integration (CI) team, these are Grafana, the log store, PagerDuty, GitHub, Kubernetes and Slack incident channels, all wired up via MCP Connectors. Claude can chase multiple leads in parallel, which helps reduce MTTR (mean time to resolution). The executors report their findings back to the orchestration agent, which synthesizes them into a coherent SITREP, or situation report.